**I'm a product manager, and a colleague told me the Unwrap plugin is meant to help with planning documents too, not only with reading feedback. Did she get that right?**

She did, going by Unwrap's own listing in the Claude marketplace. After describing how the plugin searches and analyzes customer feedback, the listing says that users can put their customers' feedback to work building data-backed roadmaps, PRDs (product requirements documents) and more. Roadmaps and PRDs are the two outputs it names, and the "and more" leaves the list open without giving further examples. The claim is the listing's, and the data behind those documents is the customer feedback that you search and analyze with Unwrap.